Ferry bookings are failing before a holiday weekend. The operator's runbook script lifts the responder's Claude ceiling, and its author had assumed that this one step also widens what the responder is permitted to do.

In Claude Enterprise these are two separate changes. The Spend Limits API, available to Claude Enterprise organizations only, handles spend: `POST /v1/organizations/spend_limits` raises the member's cap. Broader access comes from group membership instead. If responders need it, pre-provision an incident-responders group whose custom role grants that access, and add the member for the duration of the incident. The Python SDK's beta method for that is `client.beta.organization.rbac_groups.members.add`.

The group step is conditional, so a runbook whose responders need only more spend can skip it. When both changes are made, both get rolled back at close: restore the cap, and remove the member with `DELETE /v1/organizations/rbac_groups/{rbac_group_id}/members/{user_id}`.